Relevance scoring in the search-strategy skill of Anthropic's enterprise-search plugin rates each result on four factors: keyword match, freshness, authority and completeness. The weights change with the query type. Listed in that factor order, Decision queries use 0.3, 0.3, 0.2 and 0.2. Status queries use 0.2, 0.4, 0.1 and 0.3. Document queries use 0.4, 0.2, 0.3 and 0.1, and Factual queries use 0.3, 0.1, 0.4 and 0.2.